In the Civitatis plugin for Claude, a tool for searching and booking tours and activities, any activity can be opened for a closer look. Tapping into it brings up the full details, which consist of real photos, a description, the cancellation policy and ratings left by travelers.